A technical writer, Inès, edited the wording of a code-review template that her company's MCP server offers. It takes a language name and a file path as arguments, and she suspects one of them lands in the wrong sentence. Until now she has checked by reading the server's source and imagining the output.

The Prompts tab in the MCP Inspector web client shows the real thing. It appears when the connected server has the `prompts` capability, and it lists the server's prompt templates with their arguments. Inès picks her template, supplies values for the arguments, and the Inspector renders the messages that the server generates from them. This is the fastest way to confirm that a prompt produces what she intended.